The research dispatch in the `/pre-meeting` skill of Claude for Financial Advisors is the handover to the `claude-for-financial-advisors:research-read` subagent. It contains the research platform's name, every tool name found for it exactly as written, the topics, and any content type, collection, author or period the advisor asked for. Each topic is the subject alone, in plain words, with no household or account name, holding, balance, age or anything else about the client. If more than one connection is found, only one connection's tools are handed over.